**Question:** My cursor for local session messages was issued an hour ago, so it can't have expired. Why does the Claude Compliance API say it did?

**Answer:** The clock doesn't start when each cursor is issued. On the local session messages endpoint (`GET /v1/compliance/apps/sessions/local/{session_id}/messages`), cursors expire 24 hours after the walk began, where a walk is one pass through the pages. After that, you get a 400 `invalid_request_error`:

```text
The page cursor has expired. Restart the walk without a page parameter; results will reflect the current retention boundary.
```

Start again with no `page` parameter. The results may differ from your first pass: the new walk reflects the retention boundary in effect when it starts, so messages that aged out of the retention period in the meantime are no longer returned.